A podcast show-notes service missed a model retirement date. One developer tries naming the old model explicitly when starting a session, and another tries setting it on the agent again. Both requests return a 400 error.

Claude Managed Agents (beta) rejects a retired model in either place: on an agent, or in a session override, which is a model supplied when a session is created.

An override does help when it names a supported model. That model replaces the agent's retired one for that session, so the team can create the session tonight's episode needs. They should set the model's settings, such as `effort`, in the override as well. The replacement covers that session only. The agent version still uses the retired model, and creating a session with it and no such override returns a 400 error, so the agent itself still needs an update.